**What to adjust first when tuning Claude Opus 5**

A developer deciding how to steer Claude Opus 5 (`claude-opus-5`) has one main control, with five positions running from `low` through `medium`, `high` and `xhigh` up to `max`. When the work is capability-critical, `max` is the position meant for it. The control is called effort, and the July 24, 2026 launch of Claude Opus 5 presented it as the chief way to steer the model, with every level supported.